Reviewing a long session of a sailing-route planner, a developer counts sixty leftover one-turn reminders in the `messages` array and proposes a cleanup job to save tokens.

The job would save nothing and would break something. The planner runs on Claude Fable 5.2 and sends those reminders as `role: "system"` messages with `"clear_at": "next_user_message"`, under the Claude API beta `mid-conversation-system-clear-at-2026-08-21`. Once the next user message clears such a reminder, it renders nothing and costs no input tokens.

The cleared copies still belong to the record behind preserved thinking: each `thinking` block's `signature` records every message before it, and the API requires a match when the transcript returns. Removing or altering one copy either loses the reasoning after that point (`drop_block`) or fails the request (`error`). All sixty copies should stay exactly where they are, byte for byte.